A custom connector that a company's own team builds can support centrally managed authorization in Claude, as can any other connector, and Anthropic says they all work the same way for every Claude customer. The reason is that the capability rests on an open standard, the Enterprise-Managed Authorization extension to the Model Context Protocol. Anthropic identifies Claude's enterprise-managed auth as that extension's first implementation.